**A Timeline of Claude Code Hook Events**

Hooks are scripts that respond to Claude Code events. The plugin-dev toolkit's hook-development skill assigns a capability to each of several events, and they can be followed in the order that work unfolds.

**At the start.** SessionStart is the event that the skill associates with loading project context.

**Before a tool runs.** A PreToolUse hook validates the tool call ahead of execution and may approve, deny or modify it. The verdict travels in a `hookSpecificOutput` object, where `permissionDecision` is "allow", "deny" or "ask" and `updatedInput` holds modified fields. A `systemMessage` explains the outcome to Claude.

**After the tool completes.** A PostToolUse hook reacts to the result, provides feedback or logs. The exit code determines where its output goes: on exit 0, stdout is shown in the transcript, and on exit 2, stderr is fed back to Claude. Its systemMessage is included in context.

**When the main agent considers stopping.** A Stop hook validates completeness. The skill pairs Stop with SubagentStop as the two events that enforce completion standards, and it gives this decision output for Stop:

```json
{
  "decision": "approve|block",
  "reason": "Explanation",
  "systemMessage": "Additional context"
}
```

In the skill's example, the Stop prompt verifies that tests were run, the build succeeded and questions were answered. It returns 'approve' to stop, or 'block' with a reason to continue.